Priya leads a small backend team whose company builds on AWS. She wants an AI coding tool running in that environment, but she also wants it to follow her team's habits and to repeat the routines her developers perform every day. She has less than an hour to spend learning how.

The Code with Claude session "AI with Claude on AWS: From Code to Orchestration" was described as covering those three needs in 45 minutes. According to its description, participants stand up Claude Code in Amazon Bedrock first. They then teach it their team's conventions with CLAUDE.md, and finally turn their everyday workflows into reusable agent skills.

Those steps line up with Priya's list: the setup, the team habits and the repeated routines. The session's page on claude.com offers a "Watch recording" link, so she can follow it there.